After switching to an Apple Silicon Mac, a DevOps consultant worries that running workflows in containers on her laptop will hit compatibility trouble. She asks whether she must pass a special option by hand when she tests her change.

With Claude Code Base Action, the GitHub Action that runs Claude Code in workflows, she does not need to. The integration test script `./test-local.sh` runs the GitHub Action workflow locally using Docker, and on Apple Silicon Macs it automatically adds the `--container-architecture linux/amd64` flag. The contributing guide gives the reason: the flag is added to avoid compatibility issues.

She runs the script in its plain form:

```bash
./test-local.sh
```

The script's other conditions still apply on her machine. `ANTHROPIC_API_KEY` has to be set, and installing `act` when it is missing requires Homebrew on macOS.